**The Emails tag of the Zoom Events API**

The Emails tag contains two operations, and both use GET, according to the Zoom Events API reference in the partner-built Zoom plugin of Anthropic's `knowledge-work-plugins` repository:

```
GET /zoom_events/events/{eventId}/email_types                            listEmailTypes
GET /zoom_events/events/{eventId}/email_types/{emailTypeId}/send_status  listEmailSentStatuses
```

`listEmailTypes` lists the email types of an event. `listEmailSentStatuses` takes an `emailTypeId` in the path as well as the `eventId`, and it lists the sent status of event emails.